Thinking block clearing is the Claude API feature that overrides a model's default for retaining thinking blocks, the blocks that hold Claude's reasoning. Each model has its own rule for which returned thinking blocks remain in the context, and that rule is applied without any pruning by the developer. Clearing moves the default in either direction, toward keeping more blocks or toward keeping fewer. Progress updates are also subject to clearing.